**Getting files on and off the work volume**

`kubectl cp` and `kubectl exec` need somewhere to land when a Claude Code session works with a shared Kubernetes volume. Binder Gauntlet's Route B supplies that with a small pod that mounts the work volume and simply sleeps. Copies of small inputs and outputs pass through it, and brief CPU tasks run inside it, such as a folder listing or a scoring script applied to confidence files. The plugin calls it the utility pod, and `workspace.example.yaml` gives an example of both this pod and the volume.